A licensing director is about to take an estimate of a partner's trial odds into a negotiation. He expects to be asked where the percentage came from and whether anyone tested the statements around it.

The last two of the five phases in the Clinical Trial Forecast skill, part of Anthropic's anthropics/life-sciences repository, answer both questions.

Phase 4, Model, builds a Monte Carlo simulation, a model that estimates an outcome by repeated random sampling. A critic reviews that simulation. Phase 5, Report, writes the report, then checks and corrects each headline claim.

Both reviews follow the skill's design rule that separate sub-agents (helper agents) do each step, so no agent checks its own work. The director can say that a critic examined the simulation and that each headline claim was checked after the writing.